**Q: My permission rules allow this file, yet Claude Code said "Refusing to read". I thought passing the permission check was the end of it?**

There is a second step. After checking a path against your permission rules, Claude Code confirms where that path resolves once more, at the moment the tool opens the file or begins the search. If it can't confirm the path still leads to the approved location, it refuses the read, write or search and does not follow it. A typical message starts:

```text
Refusing to read /path/to/file: its symlink resolution changed after permission was checked
```

Each refusal states its own reason. Claude receives it as the tool result and the operation never runs, so in most cases you have nothing to do.